Intuit Assist for TurboTax is Intuit's AI financial assistant. Intuit integrated Claude into it via Amazon Bedrock, working closely with both Anthropic and Amazon Web Services on the project. The aim was to further boost the confidence of tax filers. Intuit brought its years of domain expertise, its data set and its proprietary tax knowledge engine to the work.